# Questions and answers: telling Claude Code to remember something

**I typed "always use pnpm, not npm" as something to remember. Where did it go?**
Into auto memory, the notes that Claude writes for itself in Claude Code. CLAUDE.md, the instruction file that you maintain, was not the destination. To get the rule there, tell Claude "add this to CLAUDE.md," or edit the file yourself through `/memory`.

**How much of auto memory loads in the next session?**
With auto memory on, the start of the index file `MEMORY.md` loads at session start, up to 200 lines or 25KB, whichever limit is reached first. Claude keeps that index concise by placing detailed notes in separate topic files.

**What happens if the index grows too large?**
Nothing blocks the save. Claude Code measures `MEMORY.md` against both read limits after Claude writes to it. If either is exceeded, the write still succeeds, and Claude receives an error that instructs it to rewrite the index.

**The project switched package managers. Can I fix the note myself?**
Yes. On your machine the memory files are ordinary markdown, open to editing or deletion at any time. Run `/memory` to browse and open them without leaving the session. When the list includes **View memories**, that option shows saved memories and lets you delete them.

**Why did my session disappear when I opened a file?**
You are probably using a terminal editor. Vim and similar editors take over the terminal until you exit. With a GUI editor such as VS Code, the file opens in its own window and you can continue working in the session.